Check your organization's policy before running a script that takes workspaces off a customer-owned bucket with the Admin API. Two requirements can block the detach in the Enterprise Frontier Safeguards (EFS) beta: one that makes customer-owned storage mandatory, and one that keeps Anthropic Human Review turned off. Whichever is in place needs to be changed ahead of the request. Skipping that step can make the request come back with `workspace_policy_violation`.